`/plugins`, typed in the prompt box of the Claude Code VS Code extension, opens the plugins dialog, which is where plugins are managed in that extension.

```text
/plugins
```

The changes you make in the dialog apply to the sessions that are open in the same VS Code window.